**Q: I use direnv so each directory gets its own environment. When Claude moves between folders in Claude Code, how do I get similar behavior?**

Use a `CwdChanged` hook, which runs when a shell command in the main conversation changes the working directory. It's intended for reacting to directory changes by reloading environment variables, activating a project-specific toolchain, or running setup scripts automatically.

For tools like direnv that manage per-directory environment, pair it with the `FileChanged` hook. A `CwdChanged` hook can return `watchPaths`, an array of absolute paths, to set dynamically which files `FileChanged` watches. It can also write variables to `CLAUDE_ENV_FILE`, and those apply to later Bash commands until the next `CwdChanged` event clears them.